**`com.anthropic.sdk.csharp*`**

`com.anthropic.sdk.csharp*` is the tracing source to register in order to collect OpenTelemetry spans from the Anthropic C# SDK. Add it, including the trailing asterisk, to your application's tracer provider, the OpenTelemetry component where tracing sources are registered:

```text
com.anthropic.sdk.csharp*
```

In the SDK's AWS package, Anthropic.Aws, native OpenTelemetry tracing was added in version 0.6.0, which was released on 2026-10-14.